**If I flip PR Steward on for our org, is there a default spending ceiling I can rely on?**

There isn't one specific to PR Steward. Turning it on for the organization takes two clicks on the Claude Ship page: the **Steward** switch, followed by **Turn on**. From then until someone sets a monthly limit, PR Steward runs with no spend limit of its own.

The limit lives at **Organization settings > Usage**. Look under **Services** and set it in the **PR Steward** row. This is an Owner's step: if you hold only the Claude Ship Admin permission, ask an Owner to set the limit before you continue with setup.